A team that wants to leave the legacy Claude Sonnet 5 without changing its base token rates or size limits has a direct target. The successor charges the same $2 input and $10 output per MTok (million tokens), offers the same context window of 1M tokens, and caps synchronous Messages API output at the same 128K tokens. That successor is Claude Sonnet 5.6, the current Sonnet model and the migration Anthropic recommends considering.